Real-estate agencies pay for a listing-writer tool whose text comes from Claude in Microsoft Foundry. The vendor's lead engineer wants Anthropic to associate that Azure traffic with the vendor's Anthropic organization, and he has the subscription ID copied and ready to paste into a form.

He should not enter it. Linking a cloud account in the Verification Portal (https://portal.anthropic.com) is normally self-service for an Azure subscription, but this case is an exception. When your own customers use Claude through your product on Claude in Microsoft Foundry, you don't link the Azure subscription yourself. The Anthropic account team links your Foundry organization instead. Because the agencies are outside customers reaching Claude through the vendor's product, the engineer's next move is a message to the account team. A link made in the portal could not be undone by the vendor alone.